`GET /v1/vaults/{vault_id}`, the beta Retrieve a Vault endpoint of the Claude API, returns a `BetaManagedAgentsVault` object. That object describes the vault named by the `vault_id` path parameter. In Claude Managed Agents, a vault is a store of credentials that agents use during sessions, so the return value is one such store's record, for example a vault whose `display_name` is "Example vault".